**Writing JSON that Sandbox Runtime's proxy will accept from a decider**

Someone implementing a decider, the process that rules on proxied requests in Anthropic Sandbox Runtime, has to omit unused optional fields, because writing them as `false`, `""`, `{}` or `[]` is a violation. The same goes for `null` values, repeated keys and fields a message doesn't define. Each message must be one JSON object in valid UTF-8 with no lone surrogates. Header names have to be lower-case tokens, and header values and reasons may contain no control character except tab, with C1 controls also banned. These are the strict reading rules of the `srt-proxy` decider protocol.